**Q: Is marking a profile "EFS eligible" just a technical flag, or am I vouching for something?**

You're vouching for something. Marking a customer's user profile as eligible for Enterprise Frontier Safeguards (EFS) makes two statements to Anthropic. One is that you established the customer's eligibility in the way the EFS terms require. The other is that you hold the required records.

Anthropic might audit those records, so finish the eligibility check and have the records in hand before you mark the profile. The meaning is the same whether you turn on **EFS eligible** in the Claude Console or mark the profile through the API.